**Which scheduled task edits need saving**

Actions on a task's API tokens apply the moment you perform them, while other edits wait for **Save changes**. Those other edits include a new name or prompt, different repositories, environment, or connectors, and trigger changes, such as adding one with **+** in the **Trigger** row. They are made in the **Edit scheduled task** dialog, reached by selecting **Edit** in the menu beside the name of a Claude Code cloud scheduled task. The feature was earlier called routines and remains in research preview.